**Worked example: a status board on T+2**

This hypothetical team follows the 5-day calendar in the close-management skill of the finance plugin in Anthropic's knowledge-work-plugins repository. The skill gives no financial advice, and qualified financial professionals should review the work.

On T+1, the first business day after month-end, staff accountants and payroll cover cash entries, payroll, accounts payable (AP) accruals, depreciation, prepaid amortization and intercompany posting. T+2 brings revenue recognition, remaining accruals, AR, AP and FA subledger reconciliations and FX revaluation, assigned to the revenue accountant, AP/AR and treasury.

The skill's dashboard tracks six attributes per task:

| Task | Owner | Deadline | Status | Blocker | Notes |
|---|---|---|---|---|---|
| Depreciation | Staff accountant | T+1 | Complete | | Reviewed |
| AP accruals | Staff accountant | T+1 | Blocked | Department spend confirmation | |
| AP reconciliation | AP/AR | T+2 | Not Started | | Needs accruals |
| Revenue recognition | Revenue accountant | T+2 | In Progress | | |
| FX revaluation | Treasury | T+2 | At Risk | | May slip |

Depreciation counts as Complete because it is finished and reviewed. Blocked applies when a dependency, missing data or an issue prevents progress. Not Started work has not begun and may be waiting on dependencies, In Progress work is active, and At Risk work is underway but may miss its deadline.

At the recommended 15-minute daily standup, the team reviews the board and flags late tasks, identifies blockers, reassigns or escalates, and assesses how at-risk tasks affect the timeline.

Waiting for department spend confirmation is the skill's root cause for late AP accruals, solved by continuous accrual estimation and cut-off deadlines. Had intercompany work stalled on counterparty confirmation, the fix would be automated intercompany matching and stricter deadlines.